An informatician named Dele keeps an internal inventory of every integration his department uses with Claude. For each one he records the exact names of the actions it exposes, and he has reached the entry for the department's research platform.

The Benchling connector for Claude provides three tools, which are the named functions a connector makes available:

```
benchling_agent
benchling_task_status
benchling_agent_edit_entry
```

All three names start with `benchling_`, and the marketplace listing at claude.com/marketplace/plugins/benchling shows them under the heading "Tools." Dele copies them into his inventory exactly as written. He adds that the connector gives access to Benchling's scientific AI in Claude and that AI Chat must be enabled in the Benchling account to use it.